**Does `"between_tools"` mean Claude reasons between tool calls? And how is it different from `"disabled"`?**

Despite the name, no. With the thinking type `"between_tools"` in the Claude API, there is no reasoning before the first tool call and no reasoning after a tool result. What you do receive is progress updates, which come back with text.

With `"disabled"`, no thinking appears at either point of the tool loop.

So neither type gives you reasoning around tool calls, and the thing `"between_tools"` offers is the readable progress updates. If you want reasoning after tool results, look at adaptive thinking, where Claude thinks when the result calls for it, on every model that has adaptive thinking.